**I'm an admin and the "Share cloud sessions" setting has vanished from the Claude Code page. Did Anthropic remove it?**

It was moved, not removed. In the Claude Code 2.1.273 release (September 15, 2026), the "Share cloud sessions" admin setting for Claude Code on the web was relocated from the Claude Code page to Data and privacy. Look for it under Data and privacy.

The move also affected who could change it. In its new location, Data and privacy admins could manage the setting as well. If your internal runbook still sends admins to the Claude Code page for "Share cloud sessions", update it to point at Data and privacy.